**Q: How can an agent hand work to copies of itself? I figured any agent with `multiagent` set was barred from those lists.**

The restriction concerns other agents' lists. In Claude Managed Agents (beta), an agent with `multiagent` set can't appear as another agent's subagent or in another agent's `workflows.predefined_agents`. It can, however, list itself in either of its own lists with `{"type": "self"}`:

```json
{
  "multiagent": {
    "type": "multiagent_20261001",
    "subagents": {
      "type": "enabled",
      "predefined_agents": [{ "type": "self" }]
    }
  }
}
```

The same entry works under `workflows`. When you read the agent back, the entry appears as the agent's own `id` and `version`. The `multiagent_20261001` type isn't available on Amazon Bedrock.